**Decision guide: is ZSky the right plugin for the task?**

ZSky, a plugin on the Claude marketplace (claude.com/marketplace/plugins/zsky), is meant for finishing images a person already has, within Claude. The first question to ask is whether the image exists yet.

**If no image exists,** ZSky is the wrong tool. It does not generate images, video or audio, and it does not write prompts either.

**If the image exists and needs a YouTube thumbnail or a cover,** the task matches the listing, which describes producing one with a correctly spelled headline.

**If one image has to run across many ad placements,** the listing covers that too: a single image exported as a matched ad set in every placement size, with the user's own copy and logo applied.

**If a product cutout needs a setting,** ZSky's listing says it can put that cutout on a backdrop.

**If the need is more mechanical,** the listing also names exact sizing, converting files between formats, making contact sheets and a brand kit that can be reused.